**Q: My Zoom Meeting SDK app never acts as host. Am I correct that I can skip the ZAK token?**

Correct. The Zoom plugin for Claude, in Anthropic's knowledge-work-plugins repository, lists `ZOOM_ZAK` as "Host flows only" in its Meeting SDK environment-variables reference. The variable holds the host authorization token for start flows, meaning flows that start a meeting.

If you add a host flow later, generate the token via the Zoom REST API user token endpoint. That origin differs from the app credentials `ZOOM_SDK_KEY` and `ZOOM_SDK_SECRET`, which are found in Zoom Marketplace -> Meeting SDK app -> App Credentials and are both marked as required.